Starting a timer or setting an alarm touches no personal data, because the phone's standard alarm and timer functions do the work. A question about nearby restaurants calls for current location (not available on Team or Enterprise plans at this time), and a scheduling request calls for calendar event details. Health Connect data comes into play only for a question that needs it, after permission, in a US-only beta for Pro, Max, and Ultra plans on Android 14 or later. Claude for Android follows this pattern throughout, accessing only the data necessary for the request at hand.